**Q: Which event delivery modes do fast-agent, mcp-use and Eve handle? I need to match a framework to a server.**

Each framework supports a different subset of the Model Context Protocol (MCP) Events extension (`io.modelcontextprotocol/events`), which lets a client subscribe to upstream events and receive them by poll, push or webhook. The community-maintained MCP Extension Support Matrix lists:

- fast-agent: poll and push
- mcp-use: poll and webhook
- Eve: webhook

These are the only modes each one supports, so fast-agent lacks webhook, mcp-use lacks push, and Eve lacks both poll and push. Most Events implementations in the matrix predate SEP-3415 reaching Final and track the draft specification. The extension is opt-in, and client and server must both declare it in the `extensions` field of their capabilities.